**Q: `claude-fable-5` and `claude-mythos-5`: still valid? OK for a new project?**

Both IDs are valid on the Claude API. `claude-fable-5` identifies Claude Fable 5 and `claude-mythos-5` identifies Claude Mythos 5, and the two models are still served. They are older versions, with 5.1 and 5.2 releases after them, so a new project should start on Claude Fable 5.2, model ID `claude-fable-5-2`. Keep in mind that the bare family name and the version-5 name mean different models. A request for "Fable 5" resolves to `claude-fable-5`, while a request for plain "Fable" resolves to `claude-fable-5-2`.